To learn which Slack channels generate usage, a Claude Enterprise organization can group its legacy token usage report by channel. A null channel does not always mean the usage happened outside Slack. It also covers some usage of Claude Tag, the Claude product in Slack, for which no channel was recorded, as well as anything logged before channel attribution was enabled. The channel, for example `C0123ABCDEF`, is returned in `slack_channel_id` by the Claude API's `GET /v1/organizations/analytics/usage_report` when the request has `group_by[]=slack_channel_id` and a `read:analytics` key.